Everything in a library-catalogue assistant's own code looks disciplined. It replays assistant turns untouched, reuses one copy of `system` and `tools`, and adds updates only at the end. It runs on Claude Fable 5.2 and reaches the catalogue server through the MCP connector. The developer asks whether she can close the ticket on protecting Claude's earlier reasoning.

Two conditions remain. Claude Fable 5.2 has preserved thinking, so its prefix check fails if `system`, `tools`, or an earlier message changed after a thinking block was produced. The three append-only habits mean no changes are needed only if nothing rewrites the requests on the way. And with the MCP connector, the code must also pin each server's tool list.

She should pin the catalogue server's list, and, if any library, proxy, or gateway handles her requests, compare what it sends with what her code sent.